**Q: We've already set up a roster of agents for our multiagent configuration in Claude Managed Agents. I assumed workflows were an either/or choice, so do we have to drop the roster to try them?**

You can keep it. The `workflows: {type: "enabled"}` setting can be combined with a roster, meaning the set of agents you have configured for multiagent coordination. That setting turns on dynamic workflows, in which the agent runs many agents in phases as a background workflow run.

Here is a `multiagent` configuration that has both `subagents` and `workflows`, with the contents of `subagents` elided:

```
multiagent: {type: "multiagent_20261001", subagents: {...}, workflows: {type: "enabled"}}
```

When you add workflows to an existing setup, also add the system-prompt line that tells the agent when a workflow run should start.